Reducing what an attacker can reach while keeping the developer's original intent is the aim behind each reachability gate that Claude designs. The test for it is strict: apply all of the gates to a freshly installed default setup, and its behavior must be identical to what it was without them. The Claude Security plugin states this as the hard requirement of gate design in Stage 1 of its attack-surface-analysis skill, Default Attack Surface Reduction.